**What do I actually pass, in Ruby, to have the Claude API switch to a backup model after a refusal?**

The feature is called server-side refusal fallbacks, and it is in beta. In the Anthropic Ruby SDK you need the beta messages call, the beta header `server-side-fallback-2026-07-01`, and a `fallbacks:` array that names the backup model:

```ruby
message = client.beta.messages.create(
  model: :"claude-fable-5-2",
  max_tokens: 16000,
  fallbacks: [{model: "claude-opus-4-8"}],
  messages: [{ role: "user", content: "Summarize the key points" }],
  betas: ["server-side-fallback-2026-07-01"]
)
```

In this request Claude Fable 5.2 is the primary model and `claude-opus-4-8` is the fallback. New Claude Fable 5.2 code should include the parameter by default, because a refused request simply stops without fallbacks. This form requires a provider with server-side fallback support.